While building a log-analysis dashboard for a game server, a PHP developer opens `server.txt` and passes the handle straight to the upload call as `file: fopen('server.txt', 'r')`. PHP responds with a `TypeError`.

The cause is the argument's type. In the Anthropic PHP SDK, uploads to the Claude Files API go through `$client->files->upload()`, whose `file:` argument accepts a `FileParam` or a string. A raw `fopen()` handle is neither. `FileParam` is the SDK's wrapper for upload content, and `FileParam::fromResource()` turns an open handle into one:

```php
use Anthropic\Core\FileParam;

$file = $client->files->upload(
    file: FileParam::fromResource(fopen('server.txt', 'r'), contentType: 'text/plain'),
);
```

Switching to the bare filename string would be the wrong repair, since a plain string is uploaded as the file's contents. This header-free call needs SDK 0.43.0 or later.